An interactive fiction game sends player scenes to Claude. Its developer wrote a wrapper that checks whether a response has `stop_reason: "refusal"`, meaning Claude declined the request, and then repeats the call with a different model. The wrapper has been pasted into several call sites and the copies are drifting apart.

The Anthropic SDK ships a built-in refusal-fallback middleware for this job. Middleware is code that the SDK runs around each request and response. When Claude declines a request with `stop_reason: "refusal"`, this middleware automatically sends the request again to a fallback model.

To use it, the developer registers the middleware, since it runs only when registered, and sends requests through `client.beta.messages`. One case still calls for handling in the game's code: on a streaming request, the middleware can hand back a refusal without resending, even when a fallback model remains.